Three Claude Platform resources stand behind an Idira Secure Workload Access (SWA) workload that uses Workload Identity Federation: a service account, a federation rule, and a federation issuer. You can send their values to the Admin API, or let a Claude Console wizard create them from the same values. For SWA, the wizard options to pick are **New provider** followed by **Custom OIDC**. The wizard opens from the **Connect workload** button on the Workload identity page, at `platform.claude.com/keys/workload-identity`.